The exam-forecast skill, part of the law-student plugin in Anthropic's claude-for-legal repository, states in its description when it should be used. It lists three phrases a user might say, "what's on the exam", "analyze past exams" and "predict the exam", and one action, sharing past exams. The relevant wording in the skill's description is:

```
Use when the user
says "what's on the exam", "analyze past exams", "predict the exam", or
shares past exams.
```